The depth limit on delegation in Claude Managed Agents (beta) allows one level: the session's coordinator delegates, and its subagents do not. Depth greater than 1 is a validation error. It is enforced when a coordinator's roster, its list of delegates, is saved. If any rostered agent has `multiagent` set on itself, the agent create or update fails. Both `multiagent` types trigger the failure, and disabling workflows on the rostered agent does not get around it.